Having to trim a request before sending it becomes less likely, Anthropic says, for long agent conversations and for requests packed with many images or documents. The claim is about a lower likelihood, since a size cap still exists. The reason is the larger ceiling on the native Claude API, where Messages API and Token Counting API requests may now reach 128 MB instead of 32 MB.